Ten minutes before a workshop, an instructor needs a shopping assistant and a store-management dashboard on screen together so that students can see both sides of one shop. The ACME retail demo in Anthropic's anthropics/commerce-agents repository starts from a single script, and a flag decides which web app comes up:

```bash
python scripts/run_demo.py retail               # API :8000 + storefront :3000
python scripts/run_demo.py retail --merchant     # API :8000 + portal :3100
python scripts/run_demo.py retail --all          # both web apps over one API
```

With no flag, the script brings up the API on port 8000 and the shopper storefront on port 3000. Adding `--merchant` starts the merchant portal on port 3100 with the API, still on 8000. The instructor wants `--all`, which runs the storefront and the portal together against one API.